A nonprofit's grant-writing assistant runs on Claude, and its developer has a slide that stacks the best result from each tuning round into one large savings claim.

That figure is too high. An eval-driven cost-reduction search makes three selections in sequence, each on the data that chose it, so per-round selection scores overstate the combined win. The headline belongs to the final joint confirm, Step 5 of the search. After the prompt climb, she re-samples effort around the chosen point at n>=3 and treats that run as the pre-registered test of the full model, prompt and effort configuration, on held-out cases if any exist. The confirm reports against the gates applied to every single change: held-out score within the named quality band, strictly cheaper beyond the registered margin, and the predicted mechanism visible in the measurements.